When a company wants committed capacity on the Claude API, or rate limits customized for it, the right step is to contact the Anthropic sales team. Usage tiers are assigned automatically and no deposit or purchase moves a customer up, so paying in more is not the way to get there. Custom limits and committed capacity both go through a conversation with sales.